# FAQ for PowerShell users of MCP tunnels

These answers cover the local Docker Compose quickstart for MCP tunnels, a research-preview feature of Claude Platform that connects Claude to a private MCP server.

**Do Windows users get a different stack?**
No. The proxy config and the Compose file have the same content as on macOS and Linux. Only the commands that write them differ.

**How is each file written?**
A here-string (PowerShell's multi-line string) is piped to `Set-Content`. The proxy config contains `$env:TUNNEL_DOMAIN` and uses the double-quoted form:

```powershell
@"
listen_addr: ":8080"
tunnel_domain: $env:TUNNEL_DOMAIN
tls:
  cert_file: /data/tls.crt
  key_file: /data/tls.key
routes:
  echo: http://hello-mcp:9000
"@ | Set-Content -NoNewline -Encoding ascii -Path config/mcp-proxy.yaml
```

The Compose file goes in a single-quoted `@'...'@` here-string piped to `Set-Content -NoNewline -Encoding ascii -Path docker-compose.yaml`.

**Is the start command special?**
It is `docker compose up -d` on all three operating systems, and it launches `mcp-proxy`, `cloudflared` and `hello-mcp` together.

**What replaces `grep`?**
`Select-String` filters the same two logs:

```powershell
docker compose logs mcp-proxy | Select-String "route configured"
docker compose logs cloudflared | Select-String "Registered tunnel connection"
```

**How many matches are normal?**
The first command should print a single line, for the `echo` route. The second should print four.

**Both commands printed nothing. Is the stack broken?**
Not necessarily. Startup takes a few seconds, so run the two commands again.